New contacts, new deals, won deals, won revenue and open pipeline can be compared between two periods in a CRM (customer relationship management system): the most recent 7 days and the 7 days that came before them. Windsor.ai for CRM, a Claude marketplace plugin, offers this comparison as a slash command, and its name is `/weekly-crm-summary`.